Alex Mullans, a product manager at Figma, described two groups whose work changes with Claude in Anthropic's case study on Figma, the collaborative design and development platform. "Product managers who think in spreadsheets and data tables can now create visual prototypes to communicate their ideas," he said. Of the second group he added, "Engineers can quickly mock up interfaces without spending time with CSS." Claude powers Figma Make, the Figma product that creates interactive prototypes or apps from written descriptions or from existing Figma designs.